**Does Tseha cover theme values like colors and spacing? I think it does, but I want to confirm.**

Yes, it does. Tseha, which is listed in the Claude marketplace and supplies an organization's development standards to Claude, provides these values as design tokens, meaning the theme values of a design system. Five kinds are named in its listing: colors, typography, spacing, radius and shadows. The reason given for supplying them is that styling should use the organization's real theme values instead of hardcoded ones. A color or a shadow in generated styling is therefore meant to come from the organization's own theme.